Usage credits are all that the analytics cost and usage endpoints reflect for certain customers. Someone reviewing Claude API spend for such an organization may read `/v1/organizations/analytics/cost` and `/v1/organizations/analytics/usage`, attempt to divide one by the other, and find that no per-token rate can be worked out. The next step is to request the rates from the person who owns the account. This limit of Anthropic's Usage and Cost Analytics API applies to seat-based Claude Enterprise plans.